**Timeline of a project run with the single-agent-loop skill**

This is the order of events when Claude follows the single-agent-loop skill from Anthropic's anthropics/single-agent-loop-kit, reading only the file for the current step.

**Opening.** Claude checks for `single-loop/PLAN.md`. An existing plan sends it to the first unticked box in the status list and then the first unticked worklist item. Without one, the work starts at step 0.

**Step 0, Audit** (`steps/00-audit.md`). The first stop follows, before anything is built on the verdicts about the subagents.

**Step 1, Baseline** (`steps/01-baseline.md`). The second stop comes before a paid run that no earlier check-in covered, which in practice is this one. Claude gives the number of conversations, a token estimate and the basis for it. The third stop comes after the baseline, before the first change.

**Steps 2 to 4, Merge, Fold and Keep as a tool** (`steps/02-merge.md`, `steps/03-fold.md`, `steps/04-as-tool.md`). These repeat once per row of the plan. The fourth stop follows each compared change, meaning once per worklist row rather than once per edit. The third and fourth stops name the next change with every eval run it needs. A merge or as-tool change takes a single run of the new variant, while a fold that produces a skill adds a with-and-without-skill check on that domain's tasks, for two runs.

**Step 5, Upkeep** (`steps/05-upkeep.md`). This is the last of the six steps.

At all four stops Claude recommends and the person decides, because the code cannot show who owns an agent, which failures hurt or what is about to change.